The `scripts/` directory of the Claude Code Migration Kit contains dependency mappers for Python, JS/TS and C headers, along with a queue runner, a manifest builder and a build daemon. A companion directory, `fixtures/`, supplies test trees and expected outputs for every script. The kit lists the two like this:

```
scripts/         dependency mappers (Python, JS/TS, C headers) + queue runner + manifest builder + build daemon
fixtures/        test trees + expected outputs for every script
```